A developer on a podcast app has Claude screen listener reviews and return a JSON verdict. His first attempt passes the whole API response object to Python's JSON parser, which fails. He needs the verdict as something his code can read.

In the Claude API's Python SDK, `response.content` holds content blocks, and the verdict is in a block whose `type` is `"text"`. Anthropic's content moderation examples find the first such block and parse its `text`:

```python
import json

# response comes from client.messages.create(...)
text_block = next(block for block in response.content if block.type == "text")
assessment = json.loads(text_block.text)

contains_violation = assessment["violation"]
```

The `next(...)` call selects by block type and stops at the first match. After `json.loads`, `assessment` exposes the fields that the prompt requested, such as `violation`. The prompt should ask for ONLY a JSON object and say not to include markdown formatting or code fences, since the text goes straight to the parser.